**What most dedicated skill-activation tools return**

Most existing Agent Skills implementations that load skills through a dedicated activation tool hand the model only the markdown instructions from `SKILL.md`. By that point the agent's harness has already pulled `name` and `description` out of the YAML frontmatter while discovering skills. The harness parses the frontmatter, removes it, and returns what is left. This is the body-only, or frontmatter-stripped, approach. Returning the whole file also works in practice, but it is the less common choice among such tools.